The Sensitivity finding is a section that appears in every decision memo from the trade-study-report skill in Claude for Manufacturing. It follows the skill's `sensitivity-analysis.md` reference. The section reports whether the result of the trade study is stable or fragile. When the result is fragile, the memo also states the weighting of the criteria at which it flips. The skill marks this section as "always present," so a stable result is reported too.